**Q: Is it `slackChannelId` or `slackChannelID`? I've seen both for Claude Tag and suspect one is a typo.**

Both are real; they belong to different SDKs. The Claude Tag API (in beta, for Claude Enterprise organizations) has the fields `slack_channel_id` and `slack_workspace_id`, and these SDKs rename them:

- **Java:** `slackChannelId` and `slackWorkspaceId`
- **PHP:** `slackChannelID` and `slackWorkspaceID`
- **C# and Go:** `SlackChannelID` and `SlackWorkspaceID`

Java ends in `Id`, while PHP, C# and Go end in `ID`, and C# and Go also capitalize the first letter. The spelling doesn't alter the meaning: as query parameters they carry Slack's own IDs, and in request bodies and responses they carry the `slch_` and `slws_` IDs issued by the API.